A user who wants to know what was assigned to them, not in one meeting but across all of them, can have Claude retrieve those tasks and action items. The capability comes from the connector for TwinMind, an AI meeting memory app, and it is one of the abilities named in TwinMind's listing in the Claude marketplace.